Pro, Max, and Ultra are the individual Claude plans, and Anthropic offers no standard discounted pricing on any of them. Contacting the Support team doesn't change this, since Support cannot issue one-off discounts or coupons. There is a no-cost route, though: anyone in a supported location can go to claude.ai and sign up for the free version of Claude using an email address.